**Why error monitoring shows no declined requests**

A dashboard that counts failed Claude Messages API calls will not include the requests that safety classifiers declined. Those requests come back as successful HTTP 200 responses, because errors describe failures in processing a request, while a decline is a reason that generation stopped. The signal lives in the response body: `stop_reason` has the value `refusal`. In Python with the Anthropic SDK, the test goes after the call returns:

```python
if response.stop_reason == "refusal":
    # Claude declined to respond
    print("Request declined")
```